**Doesn't a tool whose whole job is remembering things rule out zero data retention? I figured Claude's memory tool couldn't qualify.**

It does qualify, with one condition. The memory tool is eligible for zero data retention (ZDR), but restrictions apply to Covered Models. Check whether the model you plan to use is a Covered Model, and what the restrictions are, before counting on ZDR.

The remembering happens on your side. Memory storage is client-side: Claude requests file operations, your application runs them against storage you control, and you control data retention for those memory files. The ZDR eligibility applies to the Messages API endpoint `/v1/messages` with the `memory` tool.